While building a Claude API integration, you might see Claude call your tool and leave required parameters out. Treat that first as a sign of missing information, since the usual cause is that Claude wasn't told enough to use the tool correctly. You could reply with an `is_error` `tool_result` that names the mistake and carry on with the conversation. During development, though, the better fix is to go back to your tool definitions, add detail to their `description` values, and resend the request.